"Fall back, never stall" is a rule in the Claude for Manufacturing plugin for runs where the artifact publish tools are unavailable in the session or a call fails. The run still completes the old way: the page in the conversation, its placement line, and one plain sentence saying the dashboard was not updated. The skill gives the reason in a few words, namely tools not available, the publish was refused, or the record write failed.

> *The dashboard was not updated: the artifact tools are not available in this session. Here is today's page; save it over yesterday's.*